`s3:PutObject` on `review-responses/*` is the Amazon S3 permission that lets your users write review responses into an Enterprise Frontier Safeguards (EFS) bucket for Claude. It is not enough alone: the same users need `kms:GenerateDataKey` and `kms:Decrypt` on the KMS key that encrypts the bucket. Each response belongs under `review-responses/` and must use the bucket's default encryption. If a response is encrypted under some other KMS key, Anthropic has no way to read it.